**First time editing a Claude Enterprise MCP tunnel config. What does a single route entry look like, and can I name it `Docs.v2`?**

A route maps a name to an internal MCP server on one line, in the form `name: scheme://host:port`:

```yaml
docs: http://docs-mcp.example.corp:8080
```

`Docs.v2` breaks the naming rule twice, since names take only lowercase letters, digits, and hyphens. Use `docs-v2` instead. On the right side, give the scheme, host, and port and stop there, because the internal URL has no path. The server's path, such as `/mcp`, goes in the URL of the custom connector in claude.ai. If the internal URL uses `https://`, the proxy settings also need `include_system_cas` or a mounted `ca_file`.